Lucia, a platform engineer, has checked her downloads of Claude Desktop's remote server (`server`) and Claude Code (`claude`). They are still on her workstation, and her Linux host mounts home directories `noexec`. She needs them where Claude Desktop looks for preinstalled programs for SSH remote sessions.

That place is `/usr/libexec/claude-desktop-ssh`. She copies both files to a folder on the host that only root can write. As root in that folder, she sets `HELPER` to the SSH helper version and `CODE` to the Claude Code version that she downloaded, and runs:

```bash
P=/usr/libexec/claude-desktop-ssh
install -d -m 0755 -o root -g root "$P" "$P/srv" "$P/srv/${HELPER:?}" "$P/ccd-cli"
install -m 0755 -o root -g root server "$P/srv/${HELPER:?}/server"
install -m 0755 -o root -g root claude "$P/ccd-cli/${CODE:?}"
```

If the host has an application allowlist, both installed files go on it. Devices use these copies when `sshHostProgramsPreinstalled` is `true`, which requires Claude Desktop 6.6395.0 or later (6.6395.1 or later on a Mac).